# Comparison: three prompt pieces for frontend work with Claude Opus 4.8

Claude Opus 4.8 has a persistent default design style. Three kinds of prompt text affect what it builds, and each does a separate job.

| Piece | What it does | Who sets the look |
|---|---|---|
| Concrete spec | Replaces the default with a stated design | The prompt's author |
| Propose-first prompt | Breaks the default and varies directions across runs | The user, from the model's options |
| `<frontend_aesthetics>` block | Steers away from generic "AI slop" patterns | The model, within the block's rules |

**Concrete spec.** Anthropic's sample covers a desktop landing page for AEFRM, a supplement brand. The whole page carries a cold monochrome mood, moving from pale silver-gray through blue-gray to near-black, in place of bright accents. Horizontal sections sit in a centered max-width container with generous margins. The typeface is a square, angular sans-serif with widened letter spacing, and colors stay within five listed hex values.

**Propose-first prompt.** The model offers 4 distinct visual directions tailored to the brief before building. Each lists a background hex, an accent hex and a typeface, plus a one-line rationale. It then asks the user to pick one and implements only that choice. Developers who used `temperature` to get design variety should use this approach.

**`<frontend_aesthetics>` block.** This short snippet forbids overused font families (Inter, Roboto, Arial, system fonts) and cliched color schemes, particularly purple gradients on white or dark backgrounds. It also forbids predictable layouts and component patterns, and cookie-cutter design. It requests unique fonts, cohesive colors and themes, and animations for effects and micro-interactions. Earlier models were pointed to the lengthier snippet in the frontend-design skill, while Claude Opus 4.8 creates distinctive front ends from more minimal guidance. The block works well alongside the other two pieces.